The Predicate Device(s) part of the clinical-trial-protocol skill, in Anthropic's healthcare plugin, applies only when a device follows the FDA 510(k) pathway. The protocol names the predicate device, its manufacturer, its K-number (the 510(k) number) and its indications for use. It argues substantial equivalence on three grounds: similar intended use, similar technological characteristics (materials, design, energy source) and similar performance data. Differences from the predicate must be listed with a justification that they do not affect safety or effectiveness.